A woman who runs a small pottery studio is writing an article about glazing for beginners. She wants people to find it through search, but she does not know which phrases to repeat or where to put them.

The `content-creation` skill in the marketing plugin of Anthropic's knowledge-work-plugins GitHub repository gives a keyword strategy for this. It advises choosing one primary keyword, the main search phrase for the piece, plus 2-3 secondary keywords. The primary keyword goes in five places: the headline, the first paragraph, one subheading, the meta description and the URL slug. Secondary keywords appear naturally in body copy and subheadings.

The skill also warns against overdoing it: "Do not keyword-stuff — write for humans first". For the potter, that means placing her main phrase in those five spots and using the other two or three phrases only where a sentence reads naturally with them.